`slack_read_thread` is the tool that the Slack plugin's `standup` command, in anthropics/knowledge-work-plugins, assigns to messages that are in threads. Claude is told to use it to get the full context of the thread, so that the standup update accurately describes what the user contributed. The instruction is worded this way:

```
For messages in threads, use `slack_read_thread` to get the full context so you can accurately describe what the user contributed.
```